An engineer maintains a code-review bot whose customers are pinned to Claude Opus 5.6, Claude Opus 5.5 or Claude Opus 5. He wants a declined review handed to an older Opus model and needs to know which ones each version allows.

Claude Platform defines permitted fallback models for each requested model. Entries in a `fallbacks` list must come from that set, and so must the target of a retry that redeems fallback credit.

| Requested model | May fall back to |
| --- | --- |
| Claude Opus 5.6 | `claude-opus-5-5`, `claude-opus-5`, `claude-opus-4-8` |
| Claude Opus 5.5 | `claude-opus-5`, `claude-opus-4-8` |
| Claude Opus 5 | `claude-opus-4-8` |

Customers on Claude Opus 5 have a single choice, `claude-opus-4-8`, which is also the one model that all three versions permit. `claude-opus-5-5` is available only to the Claude Opus 5.6 group.